**Telling input from output in a Claude conversation on Bedrock**

A conversation with Claude on Amazon Bedrock contains content going into the model and content coming out of it, and each message's role marks which is which. Something you type, such as "Define quantum computing", is input, so it is labeled with the role `"user"` and called a user message. The text Claude generates in reply carries the role `"assistant"` and is known as an assistant message.